**Listing service accounts from a shell**

To fetch your organization's service accounts from a terminal, first get an `org:admin`-scoped OAuth access token, either from `ant auth login --scope org:admin` or from a workload identity federation rule. Put that token, not an Admin API key, in the `ANTHROPIC_API_KEY` environment variable, since the endpoint accepts only the token. The following curl command then calls List Service Accounts in the Claude API's beta organization API.

```bash
curl https://api.anthropic.com/v1/organizations/service_accounts \
    -H 'anthropic-version: 2026-10-21' \
    -H "Authorization: Bearer $ANTHROPIC_API_KEY"
```